Tomás coordinates professional development for a small district. He had the participant activities for his AI workshop open in a browser and began copying the text into a word processor, one block at a time, to get a file he could hand out.

No copying is needed. The learner workbook in Claude Academy's AI Fluency for pK-12 Train the Trainer course can be downloaded directly. On its Claude Academy page, buttons at the bottom of the workbook offer two formats: an HTML file and a PDF. Tomás tries the workbook himself first, as trainers are advised to do, then scrolls to the bottom and uses the button for the format he wants. The HTML file is a fillable copy, and the PDF is a printable version.